Warnings in a verification report for a Claude Agent SDK application point to areas that could be improved; they do not stop the application from functioning. The suggested response is to read each warning the report lists and then follow the references to SDK documentation that the report provides. Such reports, with an overall status of PASS, PASS WITH WARNINGS or FAIL, are produced by `agent-sdk-verifier-ts` and `agent-sdk-verifier-py`, the verifier agents of Anthropic's Agent SDK Development Plugin, whose README gives this guidance.